**Where in the response do I read the references from?**

*Building footnotes for a UI on `claude-opus-5-6`. I set `citations.enabled` to `true` on my `search_result` blocks. Is there a sources list at the end?*

Look at the answer's text blocks. In the Messages API, `claude-opus-5-6` attaches citation references to each text block that draws on a search result:

```json
{
  "type": "text",
  "text": "Every request needs an API key.",
  "citations": [
    {
      "type": "search_result_location",
      "cited_text": "Authentication: All API requests require an API key.",
      "source": "https://docs.company.com/api-guide",
      "title": "API Documentation",
      "search_result_index": 0,
      "start_block_index": 0,
      "end_block_index": 1
    }
  ]
}
```

No special prompting is required, though a prompt that asks for only JSON might produce few or no citations. Managed Agents differs: its `agent.message` events don't include citations even when they are enabled.